**Q: When Claude Code masks an environment variable, does the whole thing get replaced? My variable has a secret embedded in a longer string that my scripts need to parse.**

By default, yes: a `mask` entry in `sandbox.credentials.envVars` swaps the entire value for one sentinel, or placeholder. Setting either `extract` or `decode` changes that.

For your case, use `extract`. It takes a regular expression containing at least one capturing group, and Claude Code masks only the text that group 1 captures in each match. Everything around the secret is untouched, so the value remains parseable. For example, `"extract": "://[^:]+:([^@]+)@"` targets just the password in a connection string.

The `decode` field is the alternative for JSON Web Tokens. On environment variable entries you have to choose one, because `extract` and `decode` can't appear together on the same entry.